"Limited access" in Anthropic's Claude model pricing means that a model is available only to organizations verified through one of Anthropic's verification programs. The Cyber Verification Program is one such program. The models marked with limited availability are Claude Mythos 5, Claude Mythos 5.1 and Claude Mythos 5.2. An organization requests access by applying to the verification program that covers its use case.